**What `PostToolUse` hooks can't do in Claude Code**

`PostToolUse` hooks in Claude Code run after a tool has already executed, so they can't undo the action. They fit follow-up work, such as formatting a file with Prettier after an `Edit` or `Write` call, or sending the event to an audit service. Whatever the tool did, such as editing a file or running a command, has taken place by the time the hook starts.